With a release due in ten days, Fatima's game studio team says it has no time to learn another tool. They picture accounts, dashboards and a week of tutorials.

Claude Code is smaller than that. It is a tab in the Claude app, which some of the team may already use, or a command in the terminal, rather than a platform to learn. Anyone with Claude Desktop has nothing to install and simply signs in and opens the "Code" tab. The terminal install takes roughly two minutes. Anthropic's Claude Code champion kit suggests opening either one and trying it on one real bug. It also sets a fair limit: if Claude Code does not return value within the first session, setting it aside is reasonable.